**Writing a schema validator for Claude Managed Agents session responses. What are the constants, enums and limits?**

`type` is a constant and always equals `"session"`. `status` takes one of four strings: `idle`, `running`, `rescheduling` or `terminated`. No error status exists in that set, since errors surface as `session.error` events in the stream.

`id` is a unique string and `title` is a human-readable string. `created_at` and `updated_at` are ISO 8601 timestamp strings, as is `archived_at`, which is nullable. The limit to enforce is on `metadata`, the object of user-provided key-value pairs, which accepts a maximum of 8 keys.